While trimming a config file for a customer support assistant, a developer notices that the hostname is listed even though the server certificate already carries it. He considers deleting the line as a duplicate.

The line has to stay. In the proxy config for MCP tunnels on Claude Platform (research preview), `config/mcp-proxy.yaml` in the Docker Compose install, `tunnel_domain` is required. The proxy passes incoming requests to upstream MCP servers, and it picks one by removing the `tunnel_domain` suffix from the incoming hostname and looking up the remaining subdomain in `routes`.

```yaml
tunnel_domain: abcd1234.tunnel.anthropic.com
routes:
  echo: http://hello-mcp:9000
```

With this excerpt, a request for `echo.abcd1234.tunnel.anthropic.com` is reduced to `echo` and matched to `http://hello-mcp:9000`. The value comes from `data/tunnel-domain` with programmatic access, or from the tunnel detail page in the Claude Console in the manual flow.